A held-out leak, in eval hill-climbing of a Claude-powered app (repeated rounds of changing the app and rerunning a fixed eval), happens when score movement on test cases shapes the next change proposal. The test split is the set of cases kept away from the iteration so that it can measure the result. Two habits prevent the leak. The per-case score history in `trajectory/scores.tsv` is filtered to train rows before any focus cases are picked, and the analyzer subagent that drafts the change never refers to test cases in its proposal.